During an outage review, an on-call site reliability engineer noticed that his dashboards showed the database, the queue and the web tier, but the steps handled by Claude were missing. He wanted those steps on the same screen as everything else.

Anthropic's OpenTelemetry export, a beta feature for API accounts announced on October 14, 2026, addresses this gap. It lets a customer follow Messages API requests and Claude Managed Agents sessions in their own observability platform, next to the rest of their systems. The engineer does not need a separate viewer for the Claude portion of a workflow, because the traces arrive in the platform he already watches. To start, he can have the Claude SDK emit spans from the application, add an OpenTelemetry destination in the Claude Console for spans from the API itself, or both.